**Q: I assumed `humans` in a Claude Approvals policy means real people only. Our release script has its own user account, though. Does it count?**

Yes, if it has write access to the repository. In a people list in `.claude/approvals.yml`, `humans` means every person, authors included, and also every machine user, which is a user account that a script or an agent drives. It excludes the `claude` account, which Claude's cloud sessions commit as.

The other group keywords are these:

- `bots`: every bot and GitHub App, including Claude's apps and `github-actions`.
- `everyone`: `humans` and `bots` together. Write it alone, with no brackets, as in `from: everyone`.
- `nobody`: no account at all. Write it alone, and only under `findings`.